An office manager at a small print shop keeps rewriting the first line his customers see in their inbox. He wants it to show at once which bill is unpaid and how serious the matter is.

Anthropic's Small Business plugin settles this in its invoice-chase skill, which has one subject line template for each reminder tone. The tone comes from the customer's payment score: Gentle for `good-payer`, Neutral for `occasionally-late` and Firm for `repeat-late`.

- Gentle: `Quick reminder: Invoice #[N] for $[amount]`
- Neutral: `Following up: Invoice #[N] — $[amount] past due`
- Firm: `Past due notice: Invoice #[N] — $[amount] ([X] days overdue)`

All three carry the invoice number and the amount. The Gentle line doesn't say "past due", the Neutral and Firm lines do, and only the Firm line adds the count of days overdue.